Making a skill available to Claude in claude.ai or the Claude desktop app starts with reading its `SKILL.md` instruction file and its other files, since what the skill carries runs within your conversation. After that there are two places to activate it. On the skill's own page, look at the top for either a switch or an Enable button. From the skills list, look on the skill's row or in its three-dot menu for an option labeled Turn on or Enable.